AI Fluency for Scientists (beta), a Claude Academy course, has each learner build a personal benchmark in the part titled "Set benchmarks for the progress that matters to you." The reason given is that new models come out often and their public scores say little about one's own work. With the benchmark in hand, a learner can tell in minutes whether a new model is better at their tasks.